**Q: Since people sign in with Claude accounts when we use the Enterprise Admin Console, doesn't that mean their prompts get routed to Anthropic after all?**

No. When Claude Desktop on third-party (3P), the standard Claude Desktop app in third-party inference mode, gets its configuration from the Enterprise Admin Console, prompts still go only to your organization's inference provider, and conversations stay on the device. Anthropic hosts the console, and it does store your user list and the settings your administrators save there. Signing in with a work account is how the app downloads each user's configuration. For comparison, an MDM profile that points at your own cloud provider or gateway needs no sign-in to Anthropic at all.